**Cardboard: An AI Video Editor That Works Inside a Chat**

Cardboard is an AI video editor that appears as a plugin in the Claude marketplace. Its purpose is to take raw footage and produce finished videos, and its listing names the range it covers: social clips, highlight reels, product demos, vlogs and event recaps.

The working method is conversational. A person using the Cardboard app in Claude describes the video they want in words. Cardboard then takes the material supplied, which can be video clips, photos, recordings or a link, and builds it into an edit. That edit can be watched in the chat, changed in the chat and exported from the chat.

Two properties support this back-and-forth way of editing. First, every edit plays in the chat, so the result of a request can be seen where the request was made. Second, any change can be undone, so an instruction that produces an unwanted result can be reversed.

Cardboard is aimed at people and teams who need video without learning a timeline, the arrangement of clips in sequence on which video is normally edited. The audience named in its listing is broad. It covers creators, bloggers, youtubers and podcasters; marketers, founders and small business owners; engineers, designers, product managers and builders; and editors and educators. Teams are named alongside individuals, and the common thread is a need for finished video without learning timeline editing.